Summary first, label second, nothing else: that is the response shape Anthropic's example prompt requests when Claude classifies a support ticket. For a customer thanking the staff for their kindness, the expected output looks like this:

```
<summary>User leaves a positive review of their experience.</summary>
<intent>Support, Feedback, Complaint</intent>
```

These formatting rules are the output format instructions of the prompt. They keep the summary to one sentence inside `<summary>` tags, put the classification label inside `<intent>` tags and tell Claude to return only those two parts.